**Names, versions and digests in the Claude Enterprise MCP tunnel stack**

Three labels describe each artifact in an MCP tunnel release. The name says which component it is, the version is that component's own number, and the digest is a `sha256` value that identifies the published artifact. Anthropic lists a version and a digest for all three components of the stack: the proxy image `tunnel-gateway`, the tunnel client image `tunnel-client` and the Helm chart `tunnel`.

The release as a whole takes its number from the chart. Nothing requires the images to share that number, and in the release of December 15, 2026 they did not. Chart `3.0.0` gave the release its name, while the proxy stood at `v1.0.0` and the tunnel client at `v0.4.9`. Reading an image version therefore does not directly give you the release number.

This matters in practice on Docker Compose, where a release is found through its image digests. They are recorded in the `.env` file of the deployment directory, and you compare them with the published values. Release 3.0.0 listed these:

| Image | Version | Digest |
| --- | --- | --- |
| `tunnel-client` | `v0.4.9` | `sha256:c2c8d7e0b49f5cd892d76e9912d87a7c543d929425637d7d2fa7a57d1444f94b` |
| `tunnel-gateway` | `v1.0.0` | `sha256:c146ff0fe686494319ef97252d598165e0ae04f75ab0be15b1639bb4db176593` |

Suppose an operator opens `.env` and sees one digest ending in `1444f94b` and another ending in `db176593`. After checking the full strings against the table, the operator can record the deployment as running the images of release 3.0.0, even though neither image carries that number.